**What `workflow_run.status_running` signals once a budget changes**

`workflow_run.status_running` is emitted once for each workflow run that a budget had paused, at the point when a Claude Managed Agents (beta) session resumes. The session resumes after its budget is removed or changed to a value above the consumed list cost. The cause of each pause matters: a run halted by an interrupt is not restarted by the budget change and remains paused.